Anthropic's knowledge-work engineering plugin works without integrations, and each workflow gains from particular connectors. Standups use source control, project tracker and chat. Code review uses source control to pull PRs (pull requests) automatically. Debug sessions use monitoring for logs and metrics. Architecture decisions use a knowledge base to find prior ADRs (architecture decision records). Incident response uses monitoring, incident management and chat. Deploy checklists use CI/CD and source control.